A `.provisioned` marker file guards the install script for a wedding seating-chart app. Its author added it after a dropped SSH session, fearing that a second run would leave a duplicate tunnel behind.

With MCP tunnels on Claude Platform (research preview), that guard is unnecessary. In the Docker Compose install with programmatic access, a setup component provisions the tunnel and writes its results to `data/`:

```bash
docker compose run --rm setup
```

The command executes `setup init`, which is idempotent over `data/`. A repeat run reuses the tunnel ID and the certificate authority (CA) stored in that directory, and it never creates a second tunnel. The author can delete the marker logic but should keep `data/` intact. An empty `data/` or a changed `TUNNEL_ID` causes a new CA to be generated and registered, and a tunnel holds at most two active certificates.